Claude Fable 5.2 has two habits that can leave users uninformed during tool use. Over a long run of tool calls, it sometimes writes only a few progress updates. It might also issue its first tool call without first saying what it is about to do. The prompt can address both: ask Claude Fable 5.2 for an opening line, and ask it for regular updates along the way.